The Tekton team, first-place winners of the Claude Opus 4.8 Build Day hackathon with a 3D reconstruction platform for historic buildings, advised other builders to map the whole project before building any of it. "We built an entire PRD and a Notion board with around 50 tickets, one for each specific task," said Austin Burgess. A PRD is a product requirements document. Once the plan was set, he broke the build into separate workflows and ran them in parallel.